**`--cloud` (Claude Code CLI)**

`--cloud` behaves in two ways, depending on its argument. Given a task description, it creates a new cloud session:

```bash
claude --cloud "Fix the login bug"
```

Given a reference to an existing session, it queues a message into that session instead of creating one. The reference can be a session ID, which looks like `session_...` or `cse_...`, or a claude.ai/code URL. This second use goes together with `-p`, the non-interactive flag of the Claude Code CLI.